**Reviewing two customers' EFS keys, one in Google Cloud KMS and one in Azure Key Vault. The `anthropic-efs-user-profile` values use different letter case. Did somebody make a typo?**

Probably not, because the two clouds call for different case. For customer-held keys under Enterprise Frontier Safeguards (EFS) on Claude Platform, both clouds get `anthropic-efs-user-profile` alongside the organization label or tag that the key guide already adds.

On Google Cloud KMS it is a label, and its value is the user profile ID converted to lowercase. On Azure Key Vault it is a tag, and the ID keeps its capitals. For the profile `uprof_011CZkZCu8hGbp5mYRQgUmz9`, the Google Cloud label reads `uprof_011czkzcu8hgbp5myrqgumz9`, while the Azure tag reads `uprof_011CZkZCu8hGbp5mYRQgUmz9`. The real mistake would be capitals on the Google side or lowercase on the Azure side.